**Alteryx plugin for Claude: how many skills, and what are they called?**

Three. The Alteryx plugin listed in the Claude plugin marketplace on claude.com includes alteryx-asset-discovery, alteryx-designer and alteryx-insights.

They divide the work by task. The alteryx-asset-discovery skill finds and verifies Alteryx assets and datasets that already exist. The alteryx-designer skill inspects, builds, edits, runs, repairs and validates workflows, macros and analytic apps. The alteryx-insights skill answers business data questions using the Alteryx One Insights toolset. These three skills are listed separately from the plugin's two connections, "Alteryx" and "Alteryx Local", so those two names do not count toward the skill total.